A first skill, meaning a folder with a `SKILL.md` of instructions for Claude, should cover one piece of knowledge that is enforced inconsistently today, says Anthropic's AI-native SDLC playbook. Its examples are a security standard, an API design convention, or a brand rule. An engineer writes the skill from the policy owner's source of truth, using Claude to help. The infrastructure required is one policy with a named owner and a written source of truth. Having a CLAUDE.md helps because it keeps the agent's working knowledge in the repo, but a skill does not depend on it.